**Sending a bearer token that claude.ai never stores**

To reach `api.example.com` with a bearer token held by Claude Code's self-hosted Agent Proxy, list that host twice: in `allowed_hosts` for the token's entry in the proxy's secrets file, and under **Allowed websites** on a Claude Tag custom connector. One place alone isn't enough. On the connector, with the checkbox for secret references selected, leave the header name as `Authorization` and type only the entry's id, for example `example-api-token`. What gets saved is `secret:example-api-token`. The field where the id goes is the **Secret reference** column.